# Support playbook: "Claude stopped working in your product"

This playbook is for support staff at a company whose product uses Linked billing, the Claude Platform OAuth beta feature that charges Claude API requests to a customer's linked Claude organization.

**Background.** Your back end decides the payer on each request, you or the customer, unless Anthropic has limited your organization to billing customers, in which case the customer must be billed. Once a request is marked for the customer, the Claude API either charges them or refuses it. Your company is never charged as a fallback, so a billing problem on the customer's side shows up as refused requests.

**First step.** Ask engineering for the value of `error.details.error_code`, where `/v1/messages` reports the reason for a refusal.

**`linked_organization_spend_limit_reached`.** One code covers three situations, so ask the customer about each:

1. Has their spend through your app reached the cap they have for it?
2. Has their whole organization reached its own monthly spend limit?
3. Is there no credit on their account that can pay?

**`user_profile_not_billable`.** One possible meaning is that the customer's Claude organization can't be billed. Ask whether billing has been set up there, as its absence is one example of a cause.

**`user_profile_billing_not_authorized`.** Find out when the customer linked. A new connection can need roughly 10 seconds after the code exchange, the back-end step that completes linking. If the refused request was the first one and fell within that period, it should be sent again after the 10 seconds are over. Escalate when the refusal continues beyond that.